`platform` is the argument in the `provider "anthropic"` block that chooses a cloud target for the Anthropic Terraform provider (`anthropics/anthropic`, beta). Its cloud values map to offerings as follows.

| Value | Offering |
|---|---|
| `"aws"` | Claude Platform on AWS |
| `"google_cloud"` | Claude Models on Google Cloud (Anthropic managed) |
| `"bedrock"` | Claude Managed Agents on Amazon Bedrock |

Each value also changes which other settings the block needs.